Last spring, someone pasted the system prompt of a car-rental chat agent into the test script, along with a hand-written Claude API call. Since then the live app has gained a tool and a revised prompt, while the script has stayed as it was.

Scores from that script describe a setup that no customer uses. A re-implemented call silently measures a different setup, with no error to warn anyone. For an eval to measure what ships, its runner must call the app's real entry point, the same code path that production traffic goes through.

The team should also diff the eval's configuration against production on five items: the system prompt, the tool definitions, the model version, the sampling parameters, and the scaffolding around the call. Any difference found there means the eval config does not match what actually ships.